If a project on Google Cloud calls for the same multilingual reach as the Claude API, meaning any Claude model working across languages in the Messages API and in Managed Agents too, the offering to look for is Claude Models on Google Cloud (Anthropic managed). An agent taking requests in Indonesian and a message-based French translator can both run on it. Its sibling, the Google managed offering, has no Managed Agents listing for multilingual support.